# Briefing for an architecture board: Claude caching minimums by model and platform

Prompt caching on Claude Platform reuses a stored prompt prefix, but only when the prompt reaches the model's minimum cacheable length. The board asked whether that minimum should influence the choice of cloud.

**Finding 1: the model sets the minimum.**

| Family | 512 tokens | 1,024 tokens | 2,048 tokens | 4,096 tokens |
| --- | --- | --- | --- | --- |
| Claude Opus | 5.6, 5.5, 5 | 4.8, 4.1 | 4.7 | 4.6, 4.5 |
| Claude Sonnet | 5.6, 5.5 | 5, 4.6 | | |
| Claude Haiku | 5.5 | | | 4.5 |
| Claude Fable | 5.2, 5.1, 5 | | | |
| Claude Mythos | 5.2, 5.1, 5 | | Preview | |

Claude Sonnet 5 deserves attention: Claude Opus 5, Claude Fable 5 and Claude Mythos 5 all cache from 512 tokens, but Claude Sonnet 5 requires 1,024.

**Finding 2: four platforms share these numbers.** Wherever a model is available on the Claude API, Claude Platform on AWS, Claude Models on Google Cloud (Google managed) or Claude in Microsoft Foundry, its minimum is the one in the table.

**Finding 3: Amazon Bedrock must be checked separately.** AWS operates Amazon Bedrock (`bedrock-mantle`), and the Bedrock prompt caching documentation gives its minimums, failure behavior and usage field names.

**Finding 4: two listed models are leaving or gone.** On the Claude API and the other Anthropic-operated platforms, Claude Opus 4.5 is deprecated and Claude Opus 4.1 is retired. That status doesn't carry over automatically to Claude Models on Google Cloud (Google managed) or Amazon Bedrock, which each set their own retirement schedule.